Meetings, Team Chat and Whiteboard are examples of Zoom products to which an MCP (Model Context Protocol) server surface can be scoped, and routing should follow the product whenever such surfaces are available. This reflects the product-scoped server model of Zoom-hosted MCP, where access is governed and scoped through OAuth. The Zoom plugin in Anthropic's knowledge-work-plugins repository sets out these points in its "APIs vs MCP Routing" guide.